# Design Note: One Cleanup Tool for Files, Skills and User Profiles

Our Go tool lists resources, lets an operator pick one, and deletes it. It uses three beta services of the Anthropic Go SDK: `client.Beta.Files`, `client.Beta.Skills` and `client.Beta.UserProfiles`.

**Scope for files.** The beta Files API offers `Upload`, `List`, `GetMetadata`, `Download` and `Delete`, each with a leading `context.Context` and an `error` as the second return value. The tool needs only `List` and `Delete` from that set.

**Listing.** None of the three list calls takes an ID. `Skills.List` with `anthropic.BetaSkillListParams` sends GET /v1/skills and returns `*pagination.PageCursor[anthropic.BetaSkill]`. `UserProfiles.List` with `anthropic.BetaUserProfileListParams` sends GET /v1/user_profiles and returns `*pagination.PageCursor[anthropic.BetaUserProfile]`. `Files.List` returns the same generic page type holding `anthropic.BetaFileMetadata`.

**Deleting.** Every delete call has the shape context, ID string, params value, but the params and result types differ, so the tool keeps one branch per resource.

| Call | Params | Request | Result |
|---|---|---|---|
| `client.Beta.Files.Delete` | `anthropic.BetaFileDeleteParams` | DELETE /v1/files/{file_id} | `*anthropic.BetaDeletedFile` |
| `client.Beta.Skills.Delete` | `anthropic.BetaSkillDeleteParams` | DELETE /v1/skills/{skill_id} | `*anthropic.BetaDeletedSkill` |
| `client.Beta.UserProfiles.Delete` | `anthropic.BetaUserProfileDeleteParams` | DELETE /v1/user_profiles/{user_profile_id} | `*anthropic.BetaDeletedUserProfile` |

The file branch looks like this, with `client` as the SDK client, `ctx` as the context and `body` as a `BetaFileDeleteParams` value:

```go
deleted, err := client.Beta.Files.Delete(ctx, fileID, body)
```

A delete result is a different type from the listed item, so a variable declared as `*anthropic.BetaSkill` cannot hold what `Skills.Delete` returns.